To try a plugin that sits on local disk in Claude Code, whether as a directory or as a `.zip` archive, load it for just one session rather than installing it. A folder that holds multiple plugins works too and brings in several at once. The flag for this is `--plugin-dir`, and because it takes a single path, two separate locations mean writing it twice, as in `claude --plugin-dir ./my-plugin --plugin-dir ./other.zip`.